Sam's MCP server queues each outgoing event as a finished, signed HTTP request and replays it if the first attempt fails. A customer reports that after a twenty-minute outage none of the resent requests were accepted.

The customer's receiver is applying the freshness window from the MCP Events extension (SEP-3415, created 2026-10-05, status Final). Each webhook delivery carries `webhook-timestamp`, the request's Unix time in seconds, and a receiver SHOULD reject deliveries whose timestamp is more than 5 minutes old. Sam's replayed requests still carried their original timestamps.

The extension says each retry attempt MUST regenerate the timestamp and the signature, so that retries are not rejected by that window. Since the timestamp is part of the HMAC input, a new timestamp requires a new `webhook-signature`. Sam keeps `webhook-id` unchanged, because that identifier is reused across retries of the same message.